Placing someone's video at a chosen spot in a Zoom immersive layout starts with fetching that person's identifier through `getMeetingParticipants()`. The identifier to use is `participantUUID`, because `participantId` is deprecated. The app then supplies coordinates, a size, a stacking value and, if it wants to override the default cutout, a `cutout` shape. Any participant in the meeting can be drawn while immersive mode is active. The Zoom Apps SDK method that does this is `drawParticipant`:

```javascript
await zoomSdk.drawParticipant({
  participantUUID: participants[1].participantUUID,
  x: 730, y: 100,
  width: 500, height: 400,
  zIndex: 1,
  cutout: 'person'
});
```